A Slack bot that replies with an outdated prompt or model may be running on a stale agent ID. In the Managed Agents bridge from anthropics/claude-quickstarts, this happens when `claude-lock.json` has no entry and an ID left in `.env` or `.env.local` takes over, as Bun loads both files. Deleting those stale lines fixes it, and so does running `ant apply agents environments` in the bridge directory. The telltale sign is `from CLAUDE_AGENT_ID` in the startup line `Using agent ... (from ...)`.